After an outage at her collector, a DevOps lead at a furniture retailer finds that the API has switched off trace delivery. The collector is fixed, and a teammate suggests forcing Terraform to rebuild the thing.

The reference page for `anthropic_beta_telemetry_destination`, in the public-beta Anthropic Terraform provider, says that to enable an OpenTelemetry destination again after the API disables it, she should use the Console or the API. Terraform does not change the destination's `state`.

The teammate's idea does work in a sense: `terraform apply -replace` also gives an enabled destination. It carries a risk, though. The command deletes the old destination first and then creates a new one. If the API refuses the new destination, the old one is already gone and export stops. Re-enabling through the Console or the API avoids that deletion.